Last quarter's portfolio review with Claude came out well, but the finance director who ran it now cannot recall how she worded her requests and is rewriting them from memory. For recurring financial analyses with Claude, the recommended practice is to save successful prompt sequences as templates. A sequence is the ordered set of prompts behind the three phases of the workflow. For her review, that means the Retrieve prompt ("Using FactSet, retrieve the following for my technology holdings..."), the Analyze prompt ("Calculate the weighted average portfolio return based on position sizes..."), and the Create prompt ("Create an interactive artifact showing..."). She keeps all three in order and reuses them next quarter. The FactSet step needs the integration enabled and may require a separate subscription or API key.